Bidding software for landscaping contractors uses an agent that holds a draft quote and looks up mulch and paver prices online. The developer limited searches to three supplier sites and believes the quote's figures now stay out of any search.

In Claude Managed Agents (beta), `allowed_domains` on the `web_search` tool decides which sites results come from. It has no effect on what the query contains, and the query still reaches the search provider. If the agent handles data you would not want sent in a search query, such as an unsubmitted bid, set the tool's permission policy to `always_ask`, which holds each search for approval. In Python:

```python
{
    "name": "web_search",
    "enabled": True,
    "permission_policy": {"type": "always_ask"},
}
```

An agent with no such data, for example one that only compiles public plant-care tips, gets the other recommendation: `always_allow`.